Prosper Global ran a controlled test of Claude's severity grading for CARM, its Community Accountability Reporting Mechanism. A colleague on the CARM team put 20 real feedback cases through Claude, had them graded against the team's standard guidance, and compared the results with the grades that humans had originally given. Claude's proposed grades matched the human grades about 75% of the time in that test.